Whenever the lighting hub reconnects, a smart-home agent receives the hub's tool list afresh and passes it to Claude Sonnet 5.5 mid-chat. Earlier reasoning is rejected soon after each reconnect.

Preserved thinking on the Claude API binds each `thinking` block to the set of `tools` sent before it, along with the `system` prompt and prior messages. A connector that re-lists its tools, or a tool definition changed under the same name, has no natural append-only form unless the `inline-tools-2026-09-15` beta is used. Availability should be checked on the platform pages first. A rename-and-withdraw workaround exists, but it is rarely worth it.

Without the beta, the developer measures the reasoning lost, chooses `"error"` or `"drop_block"` for `prefix_mismatch_behavior`, sets it explicitly under its header, and logs mismatches. As long as the re-listing remains unfixed, production must not use `"error"`.